The process-letter skill, part of the Investment Banking plugin in Anthropic's anthropics/financial-services repository, advises keeping a record of how process letters are distributed in a sell-side M&A process. The log should show who received each letter and when. According to the skill, this log "becomes the process tracker".